`SESSION_TOKEN` seemed a sensible name to the developer of a subtitle-timing agent, who used it to hand each container its per-session credential. The worker in the container expects a particular name instead.

For per-session self-hosted sandboxes in Claude Managed Agents (beta), that name is `ANTHROPIC_WORK_SECRET`. It carries the work item's secret, which Anthropic issues for a single session and which the worker authenticates with. The variable is the same whether the work was claimed by `ant beta:worker poll --on-work` or by the poller in the Python, TypeScript, or Go SDK. A spawn script fills it like this, with `jq` on the poller host:

```bash
ANTHROPIC_WORK_SECRET="$(jq -r '.secret // empty')"
export ANTHROPIC_WORK_SECRET
```

The script then adds `-e ANTHROPIC_WORK_SECRET` to `docker run`. Since the agent's commands can read this variable, set it only in the sandbox serving that session and never log its value.